# Questions a team asks before trying quick entry on their Macs

*Does our plan include it?*
Yes. Quick entry, the Claude Desktop feature for opening Claude from any app, is offered to all Claude users on macOS: Free, Pro, Max, Ultra, Team and Enterprise.

*How does each person switch it on?*
Opening the updated version of Claude Desktop for the first time brings up a prompt about quick entry shortcuts. Checking **Turn on shortcut** and clicking "Continue" enables the chat shortcut. A double-tap of the Option key tests it.

*What will macOS need to allow?*
Three permissions. Accessibility is required for quick entry to function. Screen recording covers screenshots and the sharing of application windows. Speech recognition is for voice dictation and applies to macOS 14+ only. All three can be reviewed or changed under System Settings > Privacy & Security.

*How does dictation work in practice?*
On macOS 14 or later, with the voice shortcut enabled, one press of Caps Lock begins dictation and your speech appears as text in real time. Pressing Caps Lock again stops it. You review the transcribed message and click the arrow to send it to Claude.

*Some of us use Caps Lock for typing. Is it the only option?*
No. The **Voice shortcut** dropdown in Claude Desktop's settings offers Caps Lock for voice input, a custom keyboard shortcut, or disabling the shortcut entirely.